If a Claude API request that lists user profiles by status comes back with `invalid_request_error`, check which beta header it sends. The `user-profiles-2026-09-04` header and all earlier versions do not accept status filtering on the beta endpoint `GET /v1/user_profiles`. The parameter being refused in that case is `enforcement_status[]`, the filter that selects profiles marked `unrestricted`, `pending`, `restricted` or `banned`.